A junior platform engineer, Tomás, is writing his first block to list where a Bundle is attached in Slack, and he wants to know the least he has to fill in for it to work.

In the Anthropic Terraform provider (public beta), the `anthropic_beta_claude_tag_bundle_targets` data source has exactly one required argument: `bundle_id`. It is a String holding the Bundle's identifier, and that identifier starts with `capp_`. The other two arguments, `betas` and `max_items`, are optional.

```hcl
data "anthropic_beta_claude_tag_bundle_targets" "example" {
  bundle_id = "capp_..."
}
```

Tomás replaces the placeholder with his Bundle's real identifier. The prefix gives him a quick check: a value starting with `btgt_` is a Bundle Target's identifier, and one starting with `slch_` or `slws_` identifies a Slack channel or workspace, so none of those belongs in `bundle_id`.